Scans that ran in the earlier version of Claude Security (beta, Enterprise plans) were billed normally and received no promotional credit. Usage in the new experience is treated differently: credits apply on their own, with nothing to enroll in, and a project moved over from the old version qualifies for its usage there. These credits come from the Claude Security launch offer for Claude Enterprise organizations, which ends December 31, 2026.